**Plain HTTP token endpoints that Claude Code accepts**

An `http://` OAuth token endpoint at an address such as `192.168.1.50` never receives a token request from Claude Code under the default behavior, because Claude Code halts before sending it. Plain HTTP is allowed only at `localhost`, `*.localhost` (from v2.1.348), `127.0.0.1`, and `::1`, and any other token endpoint must be served over HTTPS. This rule for MCP server sign-ins belongs to Claude Code's v2 runtime.